**`environment_id` on a level that uses a restricted pool**

`environment_id` sets where Claude Tag sessions run. Once a Slack channel or workspace is on a restricted pool, a self-hosted runner pool limited to some members, the API can't alter that value. Changing or clearing it returns `400` with `runner_pool_restricted`, or `slack_channel_set_up_settings_refused` if the request also set the channel up. Reads return the pool's `ccpool_` ID like any other, and resending the ID to the level that stores it leaves the environment unchanged. The Claude Tag API is in beta for Claude Enterprise organizations only.